**Q: Setup of the product-legal plugin is done. What should I try first?**

The plugin's cold-start-interview skill, in Anthropic's claude-for-legal repository, suggests starting with the fast triage command. Pick one question from a product manager that you have already answered and run this on it:

```
/is-this-a-problem
```

The command sorts a question into fine, needs a real look, or stop. Because you already made the call on that question, you can see whether the plugin's answer matches how you calibrated it. As an alternative, the skill has Claude invite you to describe what is on your plate so that it can pick a first task for you.